**Separate read and write tools (Anthropic connector directory)**

The requirement to separate read and write tools applies to every MCP connector submitted to Anthropic's directory. A catch-all tool, meaning one that handles both safe and unsafe HTTP methods, has to be split into a read-only tool and one or more write tools. Ideally the write side is divided further by action type: create, update, and delete. Explaining inside one tool's description which operations are safe and which are unsafe doesn't meet the requirement, since the operations must live in separate tools.